**`effort` and its neighbors under the prefix check**

`effort` is a request parameter, so it lies outside a thinking block's prefix, meaning the `system`, `tools`, and messages that came before the block. The same goes for `model`, `max_tokens`, `tool_choice`, `metadata`, and `thinking.display`. When a request returns thinking blocks to a model with preserved thinking, such as Claude Haiku 5.5, the Claude API's prefix check compares only the prefix. A new value for any of these parameters on a later request therefore doesn't make earlier thinking fail that check.